**Q: Every Claude Messages API request we send sets `inference_geo="us"`. Does that also decide where our stored data lives?**

No. Claude Platform splits data residency into two independent settings, and `inference_geo` belongs to only one of them.

- **Inference geo** determines where model inference runs. You choose it per request with the `inference_geo` parameter (Claude 4.6 and later models), or you set a default for the workspace.
- **Workspace geo** determines where data is stored at rest and where endpoint processing, such as image transcoding and code execution, takes place. It is configured for the workspace in the Claude Console.

Because the two are independent, the value you send on a request has no effect on storage. Workspace geo is fixed when the workspace is created, and `"us"` is currently the only option.